**Whose code guards the disk when Claude edits files?**

Every file command from Claude ends up executed by the developer's application against a real local filesystem. That access is the reason the application has to add its own safeguards. One is to inspect each `path` value so that directory traversal, a path escaping into places it shouldn't reach, is blocked. Another is to check permissions before acting on the request. These duties come with the Claude API text editor tool, `str_replace_based_edit_tool`, whose `view`, `str_replace`, `create` and `insert` commands all carry a `path`.